Not every web tool has a connector linking it to Claude. A dashboard, a portal or some other page behind a login can still be part of a delegated task, because Claude can read the page and act on it directly in the browser. Claude Cowork handles such tools without a connector through Claude in Chrome.